**Does the `/v2` on Anthropic's Go module go in the import too, or only in `go get`?**

*I figured it was just a download detail.*

It belongs in both places. The Anthropic Go SDK's path is `github.com/anthropics/anthropic-sdk-go/v2`: run `go get github.com/anthropics/anthropic-sdk-go/v2`, then import that identical string. In the program below, the prompt becomes a text block, the block goes into a user message, and `MessageNewParams` carries it to Claude Opus 5.6. `client.Messages.New` returns an error alongside the message, so test `err` before you touch `message.Content`.

```go
package main

import (
	"context"
	"fmt"
	"log"

	"github.com/anthropics/anthropic-sdk-go/v2"
)

func main() {
	client := anthropic.NewClient()
	params := anthropic.MessageNewParams{
		Model:     anthropic.ModelClaudeOpus5_6,
		MaxTokens: 1024,
		Messages: []anthropic.MessageParam{
			anthropic.NewUserMessage(anthropic.NewTextBlock("Hello, Claude")),
		},
	}
	message, err := client.Messages.New(context.TODO(), params)
	if err != nil {
		log.Fatal(err)
	}
	fmt.Println(message.Content)
}
```